Moving to a new laptop with only the `.tf` file would leave behind something that Enterprise Frontier Safeguards (beta) customer-owned storage on Amazon S3 needs for later changes. The setup file from the Claude Console's **Connect storage** dialog has no backend block, so Terraform stores its state in the folder where you applied it. Without that state, the next apply fails at the bucket until the state is restored or you run `terraform import` for the resources. Carry over the entire folder, with `terraform.tfstate`, `.terraform/`, and `.terraform.lock.hcl` inside it.